Connecting Claude to the financial data sources that matter most for a firm's workflows, and learning how to maximize the value of those integrations, is work that customers do with help. In Claude for Financial Services, both the connection assistance and the training come from a dedicated implementation team that works with the customer.